Rendered comic-strip layouts pile up in the working folders of an illustration tool's agent sessions, and now the team wants to take away the agent's internet access. The tool runs on self-hosted Claude Managed Agents on Kubernetes, with the sandbox chart already installed. Moving that install to `egress.mode: closed` permanently deletes the `/workspace` files of every session. Sessions that have already finished lose theirs too.

After putting the `closed` block in `cma-values.yaml`, work in this order:

1. Let running sessions finish.
2. Copy out the files that you need, such as the layouts.
3. Follow the step "Remove the sandboxes of earlier sessions" from the egress gateway's install steps.
4. Run the upgrade:

```bash
helm upgrade cma kubernetes/chart --namespace cma -f cma-values.yaml --wait
```

A first install has no such migration: install the sandbox chart with the `closed` values already in the file.